An engineering lead has a puzzle: the dashboard shows sales sliding, yet the exception tracker is quiet. Nothing crashed, so where is the problem?

Fullstory's listing for its Claude connector makes an argument aimed at this gap. Analytics tools, it says, give you numbers, and error logs only catch code exceptions. Fullstory shows what users actually experienced, including silent failures, meaning breakages that never threw an error. Its illustrative example turns "conversion dropped 12%" into "the coupon field fails 5x more for logged-out users." The first statement is a symptom; the second names an element and an audience that someone can fix. The lead can add Fullstory to Claude and ask why the metric moved, and Claude can look at the sessions where users struggled without any logged error.